**Q: Whose voice are discernment-nudge questions written in, and how long can they be?**

They are written in the user's voice. The discernment-nudge skill, part of Anthropic's anthropics/skills GitHub repository, tells Claude to phrase each follow-up prompt at the end of an answer as something the user could ask Claude verbatim: first person, conversational and in question form. One of the skill's examples shows the style: "I didn't mention my state — does the security-deposit rule change by jurisdiction?" The "I" there is the user. For length, the skill says to keep each prompt under about 120 characters so that it reads at a glance.